Task 3 (Valuation Analysis) of the initiating-coverage skill, part of the equity-research plugin in Anthropic's anthropics/financial-services GitHub repository, includes a step for applying peer multiples to the company being valued. Its reference file, `task3-valuation.md`, tells Claude to choose a primary multiple at that point. For mature companies the typical choice is EV/EBITDA, which is enterprise value divided by earnings before interest, taxes, depreciation and amortization.